The basic sysVI workflow in the scvi-tools skill of Anthropic's bio-research plugin has four steps. Step 1 prepares the data. Step 2 selects highly variable genes (HVGs). Step 3 sets up and trains the model. Step 4 extracts representations. The workflow appears in the skill's reference on sysVI (System Variational Inference), and its worked example integrates a 10x dataset with a Smart-seq2 dataset.